**Q: I'm going through the OnePay integration for Claude. Is there one generic transactions tool that handles all accounts?**

No. The OnePay listing in the Claude marketplace shows a separate transaction tool for each of the five account types it names, which are Banking, Credit Card, Pay Later, Invest, and Crypto:

```
get_banking_transactions
get_credit_card_transactions
get_pay_later_transactions
get_invest_transactions
get_crypto_transactions
```

All five follow the same naming pattern, with the account type placed between `get_` and `_transactions`. These are the only tools among the integration's 20 whose names end in `_transactions`.